Understanding intent from broad prompts, writing clean and properly structured code, and producing polished interfaces were the abilities that decided Base44's choice of default model. Base44 had built a multi-model platform where each user picks the AI that generates their app. For the default, which Anthropic's case study calls the "creative center," the team selected Claude Sonnet.